A publishing house runs a copy-editing tool and a cover-blurb tool in separate workspaces. Its developer has a Claude API key scoped to the whole organization and needs each command to say which workspace it belongs to.

For such keys, Claude Platform's `ant` CLI has the global `--workspace-id` flag. It takes a workspace ID of the form `wrkspc_...` and sends it as the `anthropic-workspace-id` header:

```bash
ant models list --workspace-id wrkspc_...
```

Setting the `ANTHROPIC_WORKSPACE_ID` environment variable has the same effect, which suits a script that stays in one workspace throughout.

The flag name has a second meaning to watch for. Admin API commands define their own `--workspace-id`, and there it names the workspace that the command manages.